The sample Claude Code Productivity Report in Anthropic's `claude-code-monitoring-guide` repository illustrates how metrics become recommendations. It suggests a 30-minute workshop on MultiEdit, a tool shown with a very high acceptance rate (92%) but relatively low usage. It proposes cost guardrails in the form of alerts for sessions exceeding 5,000 tokens. It also advises optimizing prompts for the Write tool, whose acceptance rate (65%) is lower. These three recommendations rest on sample data, so they serve as examples of the reasoning and not as real findings.